**Q: How does the text in CLAUDE.md actually get to Claude in Claude Code? I assumed I had to tell it "go look at that file" in my first message.**

You don't need to point at it. CLAUDE.md is the Markdown memory file kept in a project's root, and Claude Code reads it on its own at the start of a session. Its contents are appended to your prompt, so they travel along with what you ask. If the file says "Use 2-space indentation" and you type a request for a new function, Claude receives both your request and that rule. An opening message such as "read CLAUDE.md first" is therefore unnecessary.